**Briefing: the AWS Data Analytics plugin for Claude**

AWS Data Analytics is a plugin in the Claude plugin marketplace, listed at claude.com/marketplace/plugins/aws-data-analytics. Its listing describes it twice, once briefly and once at length.

The brief version reads: "Data lake, analytics, and ETL workflows with S3 Tables, AWS Glue, and Athena." ETL stands for extract, transform and load. This summary names three kinds of workflow and three services.

In the longer version, both lists grow. Six kinds of workflow appear there: data lake, analytics, search, streaming, ETL and orchestration. Search, streaming and orchestration are the additions. Ten services are named, beginning with the three from the summary and continuing with seven more:

- Amazon Redshift
- Amazon OpenSearch Service
- Amazon MSK
- Amazon Managed Service for Apache Flink
- Amazon MWAA
- Amazon SageMaker Catalog
- Amazon EMR

For two of the services in the summary, the longer description also says what the plugin covers. On S3 Tables, it covers managed Iceberg tables. With the AWS Glue Data Catalog, it covers inventory and asset discovery.

A reader who stops at the one-line summary would therefore miss half of the workflow types and seven of the ten services that the listing attributes to the plugin. These statements of scope are the listing's own description of AWS Data Analytics.